**Async hooks: one process per execution**

An async hook in Claude Code is a `type: "command"` hook with `"async": true`, which runs without blocking Claude. Every execution of such a hook creates its own background process. With the configuration below, three `Write` tool calls produce three executions of `run-tests.sh`, and so three separate background processes.

```json
{
  "hooks": {
    "PostToolUse": [
      {
        "matcher": "Write",
        "hooks": [
          {
            "type": "command",
            "command": "/path/to/run-tests.sh",
            "async": true
          }
        ]
      }
    ]
  }
}
```